On a third-party provider or a Claude apps gateway, the way to add a remote MCP (Model Context Protocol) server is to write it into your Claude Code configuration using `--transport http`. Adding it from the terminal as a claude.ai connector depends on feature-flag fetching, and without fetching the attempt ends. Someone who disabled fetching on their own can simply enable it again. The command in question is `claude mcp add --web`, and it reports the missing fetching with either `--web is off here` or `--web isn't available with`.